**Question:** I've used `ant` against the Claude API for months and juggle several profiles. To peek at how `other-ws` is configured, I keep activating it, looking, and switching back. Surely there's a shorter route?

**Answer:** There is. Name the profile with the `--profile` flag on `ant profile get`, and the CLI shows that profile's state:

```bash
ant profile get --profile other-ws
```

Here `other-ws` is the profile being inspected, so substitute any profile name you have. The active profile is only the fallback for commands that don't name one, which is why `ant profile activate` isn't needed for a quick look. When your question is which credential source and workspace the CLI selected, run `ant auth status` and read the rows marked `(active)`.